Strict tool use (`strict: true` on a tool) and JSON outputs (`output_config.format`) are the two structured outputs features of the Claude API, and they share a gap. The API doesn't enforce string lengths, and it doesn't enforce some nonstandard schema keywords. A length limit written into a schema therefore isn't a guarantee about the value that comes back, whether that value is in Claude's JSON response or in a strict tool's input. Application code has to check these values itself.